**I'm writing my own HTTP wrapper around Claude's Managed Agents API. Which Anthropic headers does the session creation call take, and can I list several betas?**

The Create Session endpoint for Managed Agents, `POST /v1/sessions` in the beta Claude API, defines three Anthropic headers, and each of them is optional:

- `anthropic-version` is a string.
- `anthropic-beta` is an array of beta values, so your wrapper can accept more than one.
- `anthropic-workspace-id` is a string.

The session's own settings travel in the request body. That is where the required `agent` and `environment_id` parameters belong, along with optional ones like `title` or `resources`.